`api_key_requester_unconfirmed` and `sandbox_egress_restricted` are error codes listed for the Update API Key endpoint of the Claude API (`POST /v1/organizations/api_keys/{api_key_id}`). Either one arrives with HTTP status 403. The code is found in the response body as the value of `error.details.error_code`, which distinguishes one from the other since they share a status.